**Q: I keep saving screenshots to my desktop and then uploading them to Claude. Is there a less clumsy way on a Mac?**

There is. In the Claude desktop app on a Mac, quick entry (the small Claude window that opens over your current app) can show Claude your screen. Hover over a window to send a screenshot of it, or drag to capture just part of the screen. The first time you try this, choose **Turn on screenshots**. Then ask something like "Summarize what's on my screen right now" or "Help me word a reply to this message."

When you want to attach a file to Claude in the desktop app, drag it onto the app icon or open the file with Claude.